A cron job is the most fragile part of a meeting-scheduling assistant. The assistant runs on Claude Managed Agents, Anthropic's fully managed agent harness (launched in beta with the `managed-agents-2026-04-01` header), and connects to a calendar MCP server using OAuth credentials kept in a vault. The job exists only to renew those credentials, and whenever it fails, bookings fail with it.

On May 6, 2026, Claude Managed Agents added support for background refresh of vault credentials of the `mcp_oauth` type. With the calendar credential stored in a vault as `mcp_oauth`, renewal can happen in the background on the platform rather than in the developer's own scheduler.

The announcement named `mcp_oauth` credentials specifically, so the developer confirms each credential's type before retiring the job. Anthropic's guide "Authenticate with vaults" covers the setup.